The 5-minute cache lifetime shaped how Anthropic priced its Claude Opus 5.5 elapsed-time experiments of September 24, 2026. The cost model assumed a customer on the Claude API who sets a prompt cache breakpoint at the end of every request in the agent loop. Under that arrangement, a request reads the prior request's prompt from the cache and writes only the remainder. Two cases write the entire prompt: an attempt's opening request, and a request starting more than 5 minutes after its predecessor. Prices were Claude Opus 5.5's public list prices, and only model tokens were counted.